The basic streaming loop and the reference custom tool loop are two TypeScript patterns for answering custom tool calls in Claude Managed Agents (beta), and they treat the `user.message` in opposite ways. With the basic loop, you open the stream before sending the message:

```typescript
const stream = await client.beta.sessions.events.stream(session.id);
// then send the user.message
```

With the reference loop (`@anthropic-ai/sdk` 1.19.0 or later), the message goes out first and the loop starts afterward, since it ends at once when the last turn in the history is over.